Oskar, a game developer, wants help finding why a level crashes. He has a very long crash log, and he references it in Claude Code by typing `@crash.log` in his prompt. This shorthand is an `@` mention. The log doesn't come along, and he sees `not read: too large`. He starts thinking about cutting the log into pieces by hand and pasting them in one at a time.

Claude Code has a simpler recovery step. When `not read: too large` appears after an `@` mention, ask Claude to read the file by its path. Oskar drops the `@` and writes the request in plain words, naming the location: "Read the file at logs/crash.log and look for what happens just before the crash."